"No silent supplement" is a rule in the `hiring-review` skill of Anthropic's employment-legal plugin (claude-for-legal repository). If the configured legal research tool returns few or no results, Claude is to report what was found and stop, not fill the gap from web search or model knowledge without asking. It offers four options: broaden the query, try a different research tool, search the web with results tagged `[web search — verify]`, or flag as unverified and stop. A lawyer decides whether to accept lower-confidence sources.